**Three surprises for a wedding vendor finder**

A wedding planning app gave its Claude API agent a visible token allowance for shortlisting florists and caterers. Testing produced three odd results: one request was turned away outright, a very small allowance made the agent seem unwilling to do the job, and shrinking the number after each step hurt cache reuse.

All three are known pitfalls of task budgets, the beta feature that lets a supported model see a token budget and pace itself. A value under the documented floor is rejected, so the budget must be at or above that floor. Very tight budgets can produce refusal-like behavior; a sounder start is the 99th percentile of per-task token spend measured without a budget, tested up or down from there. Changing the budget partway through a task invalidates the prompt cache, so the app should set it once, on the first request, and leave it alone.